The `usage` property on a response from the Anthropic Python SDK reports the exact token usage of that request. It is available on the message object that `client.messages.create(...)` returns, and it prints as a `Usage` object with `input_tokens` and `output_tokens` values.

```python
from anthropic import Anthropic

client = Anthropic()
message = client.messages.create(
    max_tokens=1024,
    messages=[{"role": "user", "content": "Hello, Claude"}],
    model="claude-opus-5-6",
)
print(message.usage)
# for example, Usage(input_tokens=25, output_tokens=13)
```

The figures 25 and 13 are sample output; each response carries the counts for its own request.